When the Anthropic Terraform provider lists memory stores with `anthropic_beta_bedrock_memory_stores`, the `anthropic-beta` header always carries `managed-agents-2026-04-01`, along with whatever `betas` the provider itself is configured with. Sending further header values for one data source block is done through an optional list of strings on that block, the argument named `betas`. The provider is in public beta.

```hcl
data "anthropic_beta_bedrock_memory_stores" "with_headers" {
  betas = var.additional_header_values
}
```